**Q: Quick check on Zoom Contact Center flows: export is a GET and publish is a PUT, right?**

Right on both counts. The Zoom Contact Center API exports a flow with a GET request to the flow's `export` sub-path, under the operation ID `ExportFlow`. It publishes a flow with a PUT request to the flow's `publish` sub-path, under the operation ID `PublishFlow`. Each call needs the flow's ID in place of `{flowId}`.

```
GET https://api.zoom.us/v2/contact_center/flows/{flowId}/export
PUT https://api.zoom.us/v2/contact_center/flows/{flowId}/publish
```

The Contact Center reference in the Zoom plugin for Claude lists both under its Flows tag. It notes that scope names are defined per operation and says to check the Zoom API Hub operation page for the exact scopes before implementation.